**Which app gets reported in each Inference hooks frame?**

On a file frame it is the app that uploaded the file; on prompt and tool call frames it is normally the one that sent the user's most recent message. A Claude Enterprise organization's verdict server sees a code editor extension as `"ide"`, a command-line tool as `"cli"`, a desktop app as `"desktop"`, and a phone or tablet app as `"mobile"`. Browser pages count as `"web"` even on a phone. An unknown or unlisted app yields `null` or no value. Inference hooks put all this in `source.client`.